Before writing any parsing code, a developer on a genealogy research tool wants to know which parts of an Anthropic notification registration are hers to fill in, and what type each part has.

The object is an organization webhook endpoint, managed with the Admin API under `/v1/organizations/webhooks` (Claude API, beta header `webhooks-2026-10-07`). Only `enabled_events`, the event types the endpoint receives, is an array of strings. Everything else is a string:

- Set by Anthropic: `id` (prefix `wep_`), `created_at` (when the endpoint was created) and `updated_at` (when it last changed).
- Optional text for her own use: `name` and `description`.
- The rest: `url`, `state`, `disabled_reason` and `signing_secret`.

Her parser should treat `signing_secret` as possibly missing, because only the responses that create the endpoint or replace the secret include it.